# How oversight moves to the customer under Enterprise Frontier Safeguards

Anthropic Human Review is the review of a workspace's prompts and responses by a small, specialized team at Anthropic. Enterprise Frontier Safeguards (EFS), a beta offering, never runs alongside it. On Claude Models on Google Cloud (Anthropic managed), the Claude Console turns that review off when an admin saves or creates an EFS workspace with the customer's bucket. After the change takes effect, Anthropic's team stops reviewing new prompts and responses from the workspace, and the customer's reviewers handle Safety Cases, the cases that Anthropic sends for the customer to review.

**The response clock.** A team has 7 days to respond to a Safety Case. The count begins when Anthropic sends the case, whether or not a reviewer has noticed it yet. For that reason, the team needs to monitor its storage bucket.

**Transcripts depend on the Compliance API.** A request sent while the Compliance API is off might have no Transcript, and enabling the API afterward might not supply one. An admin confirms the **Compliance API** toggle on the Compliance page (platform.claude.com/data-controls/compliance) before any request goes out, and the toggle stays on from then on.

**Some settings changes are missing from Cloud Audit Logs.** A reviewer who wants to know when Anthropic Human Review changed for a workspace won't find the answer in Cloud Audit Logs. These edits on the Claude Console's Data retention page go unrecorded there:

- a workspace's Anthropic Human Review, storage, or key
- the policy for new workspaces
- storage destinations